**Q: I manage cloud budgets and don't really write code. A colleague sent me the "Claude with Amazon Bedrock" course and called it a general overview. Is it aimed at people like me?**

Your colleague's description doesn't match the stated audience. The Claude Academy course "Claude with Amazon Bedrock" is meant for developers who want to add AI features to their apps. It expects proficiency in Python before you begin, and its lessons deal with hands-on work such as making API calls, implementing tool use and building retrieval pipelines. The people on your team who will get the most from it are the engineers who plan to put Claude into an application through Amazon Bedrock.